**Q: A user sent a follow-up while our Managed Agents agent was still working, and the trace shows two turn spans. Shouldn't one continuous run be one span?**

Two spans is the expected result. The Claude API emits an `anthropic.session.turn` OpenTelemetry span for each turn, and a turn covers the agent's work on a session thread for one trigger. If the agent reads a new message during a turn, that turn ends and another one starts, which gives the follow-up its own span. Threads that use async tools are the exception: there, the new message joins the current turn instead of ending it, so the work stays in one `anthropic.session.turn` span.